Grading a retrieval augmented generation (RAG) pipeline end to end requires a verdict on each answer, and Anthropic's Claude Cookbook RAG guide of July 2, 2024 got those verdicts from a judge model. Claude 3.5 Sonnet, the judge in the recorded run, weighed each Generated Answer against the Correct Answer and returned its reasoning along with a true or false result. The reasoning went in `<explanation>`, the result went in `<is_correct>`, and `<content>` wrapped both, as in this abbreviated failing verdict:

```xml
<content>
<explanation>The Generated Answer is incorrect. ...</explanation>
<is_correct>false</is_correct>
</content>
```